Results for an audiobook-blurb writer include a `ref` field, and one record points to `../../notes/draft.txt`. The developer's page generator opens whatever path it is given and inlines the contents.

In Claude's eval and hillclimb workflow, a path taken from eval data, such as an id or a `ref`, is data too. A hand-written page (one beyond the generated `report.html`) may read, inline or link it only when it is a regular file that resolves inside the flow directory, the run's folder laid out as `.claude/hillclimb/<flow>/`. Four kinds of path never qualify: a symlink, a path containing `..`, an absolute path and a URL. The `draft.txt` record fails the check, so the script neither opens nor links it.

One page has a different boundary. For the inputs review page, which shows the test inputs, the file must resolve inside the directory the inputs came from.